**Claude as the writer of tool schema descriptions**

Claude can write the descriptions that go into a tool schema. A developer building a tool for Claude on Amazon Bedrock who is stuck on the wording can paste the function into Claude and ask it to write the descriptions. This applies both to the tool description, which explains the tool as a whole, and to property descriptions, which explain the individual arguments of the function.